`project_created`, `project_renamed`, `project_deleted` and `project_visibility_changed` are the Claude Enterprise audit log events on the `chat_project` entity. The visibility event includes `updated_privacy`, the project's new privacy or visibility. `project_document_created` and `project_document_deleted` record a document being added to or deleted from a project's knowledge base, and their entity type is `chat_project_document`. Audit log exports don't include the new version of projects (beta).